A developer building a repository review bot lets Claude hand a list of jobs to parallel helper agents. The list parser sometimes crashes because the input is a string instead of an array.

Anthropic's orchestration-mode example for the Claude API (Python SDK, `claude-opus-5-6`) guards against this. Its Workflow tool, an application-defined tool that fans subtasks out to subagents, passes the `subtasks` input through `normalize_subtasks`. The function accepts an array, that array JSON-encoded as one string, or a newline-separated list:

```python
import json

def normalize_subtasks(raw) -> list[str]:
    if isinstance(raw, str):
        try:
            raw = json.loads(raw)
        except json.JSONDecodeError:
            raw = raw.splitlines() if "\n" in raw else [raw]
    if not isinstance(raw, list):
        return []
    return [task.strip() for task in raw if isinstance(task, str) and task.strip()]
```

A string goes to `json.loads` first. If parsing fails, it is split into lines, or wrapped as a one-item list when it has no newline. Only non-empty stripped strings survive.